**Q: New to Zod here. The Canopy build plan says its types come from schemas. What does that actually look like in code?**

In the Canopy build plan, the specification for a JIRA-like app in Anthropic's archived `riv2025-long-horizon-coding-agent-demo` repository, the file `shared/src/types.ts` uses the `z.infer` pattern. It imports Zod, imports all the schemas under one name, and then exports one type per schema:

```typescript
import { z } from 'zod';
import * as schemas from './schemas';

export type CreateProject = z.infer<typeof schemas.CreateProjectSchema>;
export type Issue = z.infer<typeof schemas.IssueSchema>;
```

Each exported type in the file follows this same one-line form, wrapping `typeof schemas.<SchemaName>` in `z.infer`. So `Issue` is derived from `IssueSchema`, and `CreateProject` is derived from `CreateProjectSchema`.